**Q: More choices should mean better odds of a yes. So when I can't tell a customer's budget, five packages would beat three, right?**

A: Not according to the proposal-builder pricing method in Anthropic's small-business plugin. It says two or three tiers work well when the customer's budget is unclear, and that more than three causes paralysis.

The method anchors with the recommended option, saying which one it is and why in a single line, since an unlabeled menu makes the customer do the owner's job. It also warns never to present an option the owner would not actually want to do. A cheap tier that produces a bad outcome damages the owner when the customer picks it.